When every user's prompt opens with content unique to that user, nothing written to the Claude prompt cache beforehand is common to the requests that follow. A very short prompt has a different issue: writing it cold costs almost no time, and it may be under the cacheable minimum anyway. Varying prefixes leave nothing shared to prepare, and small ones leave little delay to remove. Both are cases for omitting the `max_tokens: 0` pre-warm.